With the Admin API, a program administers a Claude Console organization, the kind of organization meant for building with the Claude API. Its reach there covers members, workspaces and Developer API keys. Members are the people who each hold one organization role, such as admin or developer. Workspaces are where requests to Claude run. Developer API keys call Claude in one workspace or several. The program first needs an admin credential, meaning an Admin API key or token.